Social media is covered by four tools when Claude is connected to HubSpot. Posts appear in the names `read_social_posts` and `manage_social_posts`, channels in `get_social_channels`, and post analytics in `get_social_post_analytics`. The Claude marketplace page that lists all four, among tools for records, segments and marketing email, is the one for the HubSpot integration for Claude.